Spotting a thinking block in a Claude API stream takes two checks in the Anthropic Python SDK, one for its opening and one for its content. The opening is a `content_block_start` event with `event.content_block.type` equal to `"thinking"`. The content follows in `content_block_delta` events, and the ones to read have `event.delta.type` equal to `"thinking_delta"`, with the words held in `event.delta.thinking`. Here `stream` comes from a `client.messages.stream(...)` block.

```python
for event in stream:
    if event.type == "content_block_start":
        if event.content_block.type == "thinking":
            print("\n[Thinking...]")
    elif event.type == "content_block_delta":
        if event.delta.type == "thinking_delta":
            print(event.delta.thinking, end="", flush=True)
```